**Q: How does the litigation-legal plugin record the way a new matter came in? Is it just a free-text note?**

It is a fixed choice. The source step of `/matter-intake`, a skill in the litigation-legal plugin of anthropics/claude-for-legal, asks how the matter arrived and takes one of six values:

```
demand-letter | complaint-served | subpoena | regulator-inquiry | internal-report | pre-suit-threat
```

At the same step the skill invites the user to supply the document that started things: "If you have the initiating document (complaint, demand, subpoena), attach or share the path. It sharpens the intake." The skill calls this a seed document opportunity, so a served complaint can be attached directly or pointed to by its file path.